Having to drop blocks that fail is the risk of reconfiguring a live conversation while migrating to Claude Opus 5.6. Picture an agent that is twenty turns into a task when you deploy a revised tool definition or system prompt. Introducing the revision only in conversations that begin afterward is the recommended route. The Messages API fields concerned are `tools` (C#, Go: `Tools`) and `system` (Ruby: `system_`; C#, Go: `System`).